A garden-advice agent has saved a wrong frost date in its notes and repeats it in later sessions. The developer's workaround is to start a session and ask the agent to fix its own file.

Claude Managed Agents memory stores (beta), which hold text documents across sessions, can be managed directly through the API with no session involved. That suits correcting bad memories, building review workflows, and seeding a store before any session runs. Existing memories are changed with `client.beta.memory_stores.memories.update()`. Seeding a new one in the Python SDK looks like this:

```python
client.beta.memory_stores.memories.create(
    store.id,
    path="/frost_dates.md",
    content="Check the regional frost table before advising on planting.",
)
```

Create does not overwrite, so the wrong date in an existing file needs the update call.